A `memory_store` entry in a Claude Managed Agents session's `resources[]` attaches a memory store, a persistent collection of text documents in public beta. Two fields are required: `type`, set to `"memory_store"`, and `memory_store_id`, an ID of the form `memstore_...`. The `access` field is optional. It takes `"read_write"`, the default, which lets the agent create, edit and delete files under the mount, or `"read_only"`. This Python entry sets `access` explicitly:

```python
{
    "type": "memory_store",
    "memory_store_id": store.id,
    "access": "read_only",
}
```